**Starting a conversation about not storing prompts and responses**

A team that wants Anthropic not to store its prompts and responses at rest begins by identifying its platform. On Claude Platform on AWS, the team speaks with its Anthropic account representative, and teams on Claude Models on Google Cloud (Anthropic managed) do the same. On the Claude API, the route is the Anthropic sales team. What the team asks for is zero data retention (ZDR), in the form called Legacy ZDR.